**`defaultModelEffort` and `alwaysStartWithDefaultModel` without a model list**

Neither `defaultModelEffort` nor `alwaysStartWithDefaultModel` depends on an `inferenceModels` list in Claude Desktop on third-party (3P). The first key sets the effort level that the default model starts at. The second, when `true`, starts every new chat, task, and Code session on the default model. Both keys also apply when model discovery, which fills the model picker from the provider's model list at launch, supplies the models instead.